Typing "Start fine-tuning on my adapted dataset and pick a suitable base model" asks Claude to choose a model and begin training. "Import this Hugging Face dataset and adapt it for fine-tuning" prepares the data beforehand, and "List my Adaption datasets" shows what already exists. All three appear as example prompts for Adaption, a plugin in the Claude marketplace.